**Output.ai: a workflow development plugin for Claude Code**

Output.ai is a plugin in the Claude marketplace, where it appears under the label "Workflow development tools". Its listing describes it as a workflow development toolkit for Claude Code. The toolkit has three kinds of parts: agents, skills and a hook.

The first part is a set of 5 specialist agents, each named for its role. According to the listing, these are a planner, a builder, a debugger, a prompt writer and a quality reviewer.

The second part consists of skills that are run as slash commands. The listing counts 40+ of these slash-command skills and names four areas that they cover: scaffolding, debugging, evaluation and credential management. Debugging therefore shows up twice in the Output.ai plugin, once as the role of a specialist agent and once as an area that the skills address.

The third part is a SessionStart hook. This hook auto-loads the conventions of the Output SDK, and the listing gives its purpose as letting Claude understand the framework before the first prompt. Because the loading is automatic, it takes place ahead of anything that the developer types.

Taken together, the Output.ai listing offers a Claude Code user five agents, more than forty skills and one hook, all directed at workflow development.